A cheaper Claude model handles easy turns with one prompt, and the primary model handles hard turns with another. Keeping the last version of each prompt and tool list is correct for running conversations but incomplete. When one model prefix-checks the other's thinking blocks, meaning it verifies that the history before them is unchanged, the check still fails. Two remedies exist. Without `adaptive` thinking, unify `system` and `tools` across the models and delete all earlier thinking once. With `adaptive` thinking, set `prefix_mismatch_behavior` to `"drop_block"` on the checking model's requests.